A board member at a youth reading charity questions a line in next year's plan. The charity's storytelling app for young readers uses Anthropic's API, and staff have set aside time for extra safety work. He asks why a children's product should need more protection than the tool the charity's adult volunteers use.

The director can point to the reasoning behind Anthropic's guidelines for organizations serving minors. Anthropic recognizes that children have unique vulnerabilities and needs in digital spaces. The guidelines have two stated aims: to create a safer digital environment and to mitigate risks. Because young readers interact directly with the storytelling app, the charity is among the organizations that should implement the safeguards, which span added technical measures, compliance with child safety and data privacy regulations, and telling users that they are interacting with an AI system.